Anyone who wants to watch Claude generate hypotheses, optimize protocols and carry out bioinformatics analysis can find live demonstrations of those three capabilities in an Anthropic webinar available on demand. The demonstrations sit alongside remarks from life sciences industry leaders. Anthropic titled the session "Claude for Life Sciences: Accelerating Discovery from Hypothesis to Breakthrough."